`cache_read_input_tokens` stuck at zero across repeated Claude API requests with an identical prefix points to a silent invalidator, meaning something that alters the cached prefix unnoticed. Prompt caching is a prefix match, so any byte change invalidates everything after it. In Python code, check for `datetime.now()` or a UUID in the system prompt, unsorted `json.dumps()` output, and a tool set that varies between requests.

```python
print(response.usage.cache_read_input_tokens)  # 0 on every repeat: audit the prefix
```